Before an agent in Claude Managed Agents (beta) can reference expertise you authored through its `skills` array, you need a `skill_*` ID for it. The ID is returned once you upload a directory holding `SKILL.md` and whatever supporting files go with it. A zip archive works, and so do individual files. Send the bundle directly to the Skills API, not the Files API. The result in your workspace is a custom skill. This upload path does not apply on Amazon Bedrock, where skills come from folders.